**In the Claude Cookbook latency recipe, a helper's timer starts at zero when it spawns, right?**

It doesn't. In "Multi-agent teams under latency pressure and budgets", the clock belongs to the team rather than to any one agent. The Python code creates a single `TeamClock` object per task, and the lead and every helper hold a reference to that same object. A helper spawned about three minutes into the task sees `[elapsed 182s]` on its very first turn, not 0s.

The optional time budget lives on the same object, so it is shared as well. With a 600-second budget, that late helper sees `[elapsed 182s / 600s]`, which reflects what the team has already spent. It does not receive a fresh 600 seconds of its own.